**Cloud runs that depend on the user's computer**

Some scheduled tasks run in the Claude Enterprise cloud yet can't get to their folders unless Claude Desktop on the owner's computer is open. The app is the path to those folders: through it, a run reads and edits files there and executes commands on them inside that computer's sandbox, and Anthropic receives the contents of each file that is read. This describes the runs of scheduled tasks that Claude Desktop has moved to the cloud, including ones migrated from a cloud provider setup.